Proactive or scheduled work needs a stated division of responsibility: Claude should be told which parts it owns and at which points the person decides. One method lets Claude suggest work by itself in a given workspace channel. A person writes a single goal that is both ambitious and measurable, posts it in a channel that Claude reads, and pins the post. In Claude Tag, this pinned goal is called a north star.